**`BetaMessageCreateParams`: cannot find symbol**

Claude API, Java SDK. I've got `BetaMessage` and `BetaStopReason` importing fine, so by the same pattern the request should be `BetaMessageCreateParams`. What am I missing?

**Answer:** The pattern breaks for the request type. Several beta-endpoint types do carry the prefix, including `BetaMessage`, `BetaStopReason` and the `BetaTool*` classes, but the beta request class is named plain `MessageCreateParams`, exactly like the non-beta one. Only its package, `com.anthropic.models.beta.messages`, marks it as the beta version.

```java
import com.anthropic.models.beta.messages.BetaMessage;
import com.anthropic.models.beta.messages.BetaStopReason;
import com.anthropic.models.beta.messages.MessageCreateParams;
```

Use that class with `client.beta().messages()`. The identically named class in `com.anthropic.models.messages` belongs to `client.messages()`.